The Claude for Small Business plugin includes workflows for common business work. Among them are a workflow to plan payroll, a workflow to close the month, and a workflow to get a Monday brief. Claude Academy shows these three, along with what Claude does at each step, in the resource "Using Claude for your small business".